Someone looking for chord shapes, tunings or strums can find a plugin for those topics in the Claude plugin marketplace on claude.com. The same plugin also offers a metronome, songs to play, and easier chords with a capo. It was made by system operator and is marked as Anthropic verified. The name to look for is Basic Music, described in one line as "Chord shapes, easier chords with a capo, tunings, strums, a metronome and songs to play."